`IZoomVideoSDKChatHelper` sends in-session chat messages in the Zoom Video SDK for Linux. It is obtained with `getChatHelper()` on the SDK object, which the Zoom plugin's Linux guide in anthropics/knowledge-work-plugins names `video_sdk_obj`. `sendChatToAll` takes just the text and reaches everyone, while `sendChatToUser` takes a user and the text and sends a private message.

```cpp
IZoomVideoSDKChatHelper* chat = video_sdk_obj->getChatHelper();
chat->sendChatToAll("Hello!");
chat->sendChatToUser(user, "Private message");
```